Before committing a sprint to a Claude-powered help widget, Daniel, the lead developer at a bike-rental company, wants the smallest Ruby program that sends Claude a greeting and prints whatever comes back.

The Anthropic SDK for Ruby handles this with one call. Daniel creates a client and calls `messages.create` on it with three keyword arguments: `max_tokens`, `messages` and `model`. The call returns a message object, and the reply is read from its `content`.

```ruby
require "bundler/setup"
require "anthropic"

anthropic = Anthropic::Client.new(
  api_key: ENV["ANTHROPIC_API_KEY"] # This is the default and can be omitted
)

message = anthropic.messages.create(
  max_tokens: 1024,
  messages: [{role: "user", content: "Hello, Claude"}],
  model: Anthropic::Model::CLAUDE_OPUS_5_6
)

puts(message.content)
```

The program needs Ruby 3.2.0 or later and the `anthropic` gem in the Gemfile.